"Why did it stop?" is the support question an ad-copy generator keeps getting. Its logs say only "agent paused", so the team cannot tell whether the agent declined a request or is waiting on the app.

Claude Managed Agents (beta) reports the cause on the idle event. In the C# SDK, `BetaManagedAgentsSessionStatusIdleEvent` carries `idle.StopReason.Type.Raw()`, the reason the session went idle, and `idle.StopDetails`, which can show a refusal. Logging both gives support something to read.

One reason needs separate treatment. When `StopReason.Value` is `BetaManagedAgentsSessionRequiresAction`, the turn is still open, so the client continues reading the event stream. Any other stop reason ends the loop. Inside the `switch (e.Value)` that handles each streamed event `e`:

```csharp
case BetaManagedAgentsSessionStatusIdleEvent idle:
    Console.WriteLine($"Idle: {idle.StopReason.Type.Raw()} {idle.StopDetails}");
    done = idle.StopReason.Value is not BetaManagedAgentsSessionRequiresAction;
    break;
```

The `done` flag tells the loop when to exit.